**Q: How does Anthropic's Zero Trust for AI agents guide break down the work of learning what an agent normally does?**

The guide calls this baseline establishment and describes it at three capability tiers, each building on the one before. At the Foundation tier, people manually define the behavior patterns they expect from an agent. At the Enterprise tier, the baseline is learned automatically from the agent's normal operations. At the Advanced tier, the baseline is refined continuously and paired with drift detection. The purpose at every tier is the same: an established picture of agent behavior makes it possible to detect anomalies that may indicate compromise or malfunction.